Before turning on HD video, a virtual background or a video processor in the Zoom Video SDK for Web, code should confirm that the feature is supported, according to the Zoom plugin's singleton hierarchy guide. Starting HD with `stream.startVideo({ hd: true })` is preceded by `stream.isSupportHDVideo()`. Applying `stream.updateVirtualBackgroundImage('blur')` is preceded by `stream.isSupportVirtualBackground()`. The two-step sequence of `stream.createProcessor(params)` and then `stream.addProcessor(processor)` runs only after `stream.isSupportVideoProcessor()` passes.

```javascript
if (stream.isSupportVirtualBackground()) {
  await stream.updateVirtualBackgroundImage('blur');
}
```